**Q: I'm writing a nightly job that talks to an MCP server with no human logging in. I assume I have to hand-roll the token request and a refresh timer, since the SDKs only do the browser login?**

You don't need to write either. The official MCP SDKs for TypeScript and Python have built-in support for client credentials authentication, the OAuth flow in which an application proves its own identity with a client secret or a signed JWT instead of a user's approval. Both SDKs acquire the access token and refresh it automatically. You create a credentials provider, attach it to the connection, and make your calls. The automatic refresh is useful here because client credentials tokens typically have shorter lifetimes than user-delegated ones.